Tomás is blind and manages his department's Claude accounts with a screen reader and keyboard. After revoking a key, he used to hear nothing and lose his place on the page, so he would tab down from the top again to work out whether the action had succeeded.

Release 2026.08.28.1 of Claude for Government improved screen reader and keyboard support in the Admin Console for this kind of work. Actions such as revoking a key or saving seats began announcing their result, and keyboard focus began returning to the control that was used instead of being lost. Tomás can revoke a key, listen for the outcome, and carry on from the same control.

The same release also covered signing in. The page that an emailed sign-in link opens started announcing its result to screen readers, so he hears what happened after following the link.